**Q: What's inside the ZIP I get for an Artifact version from the Compliance API, and how can I tell whether it finished downloading?**

A ZIP archive from `GET /v1/compliance/apps/code/artifacts/{artifact_id}/versions/{version_id}` with `multi_file_format=zip` holds one top-level folder, named for the Artifact and version. Inside that folder are an index called `files.json` and, under `files/`, the version's files that the archive includes.

The index is written last, which makes it your completeness check. Treat the archive as incomplete if it cannot be opened or if its top-level folder has no `files.json`. The `200` status won't settle the question, because a download can stop early after that status has been sent, and ZIP archives never carry a `Content-MD5` header.